Resume permission for an agent in self-hosted Claude Managed Agents follows a general rule with one exception. Generally, anyone who can update an agent can pause it and resume it. The exception covers agents paused by an administrator or by risk detection, the feature that flags risky agent sessions. Only an administrator can resume an agent paused in either of those ways.